**Session budgets and workflow runs in Claude Managed Agents**

A session budget caps what a Claude Managed Agents session (beta) spends, including its workflow runs, the background programs of many agents started through dynamic workflows. You set the budget when creating the session, and you can't add one to a session that already exists. Its amount is in cents, so "500" is $5. Runs pause once the session reaches the budget. Those that the budget paused resume when you raise or remove it, unless an interrupt also paused them. Dynamic workflows need the `multiagent_20261001` type, which Amazon Bedrock doesn't offer.